**`iss` and `issuer_url` must change together**

The `iss` claim names the issuer in an identity provider's tokens, and `issuer_url` is the matching setting in self-hosted Claude Managed Agents. While the two differ, the server refuses all of that provider's tokens. When you move an issuer to HTTPS for an upgrade from 0.17.0 or earlier, change the provider's `iss` and the running release's `issuer_url` at the same time. Afterward, put the same `issuer_url` in the new release's settings.